**A machine without figures is never 0%**

A missing figures-block row does not become a zero on the plant floor view, and it does not enter any average. When `daily-production-report` draws a machine for which the figures block holds no row, it colours the machine grey, excludes it from all averages and marks it "No data". Showing 0% in this case is ruled out by the floor layout contract of the claude-for-manufacturing plugin.